Seeing every SDK pattern on a single page helps when building your own components in Anthropic's Agent SDK workshop repository, anthropics/agent-sdk-workshop, because the extension recipes reuse patterns the workshop has already taught. The repository provides a one-page reference card for this, meant to stay open while you work. It is found at `docs/CHEATSHEET.md`, reachable from the `extend/` directory as `../docs/CHEATSHEET.md`.